A project tag key's list has a maximum number of active values in the Claude API's beta. When a key is already at that maximum, some values need to be archived in claude.ai's settings first. The API identifies a full list with HTTP status 400 and the error code `too_many_listed_tag_values`, whose `details` object is `BetaTooManyListedTagValuesErrorDetails`.

```
error_code: "too_many_listed_tag_values"
```